**The `get_weather` example tool function**

`get_weather` is an example tool function, a Python function that Claude can call, shown in Claude Academy's course on Claude with Google Cloud's Vertex AI. It first looks at the location it was given and raises a `ValueError` if that location is empty. Otherwise it calls a weather API and returns JSON. The example demonstrates two best practices for tool functions: validating inputs and providing clear error messages.